**`--json-schema` before Claude Code v2.1.205**

The `--json-schema` flag behaved differently in Claude Code versions earlier than v2.1.205, in two respects. An invalid schema produced unstructured output and raised no error. In addition, any schema that used the `format` keyword, such as `"format": "email"`, was treated as invalid. From v2.1.205, a schema that fails compilation in non-interactive mode makes `claude` exit with code 1, and `format` is accepted as an unenforced annotation.